`mcp__claude_ai_Apollo_MCP__apollo_emailer_campaigns_add_contact_ids` is the tool with which the Apollo plugin's `sequence-load` skill enrolls newly created contacts in an Apollo.io outreach sequence. The sequence ID goes into two parameters, and the full set is:

```
id: the sequence ID
emailer_campaign_id: same sequence ID
contact_ids: array of created contact IDs
send_email_from_email_account_id: the chosen email account ID
sequence_active_in_other_campaigns: false
```

The skill describes `false` for `sequence_active_in_other_campaigns` as the safe default.